A tool function, the Python function that runs when Claude needs extra information, is only the first step in giving Claude a tool in an application built with the Claude API. Two tasks follow once the function is written. The developer writes a JSON schema that describes the function to Claude, and then integrates the tool into the application's chat system.